`read_only` on a Claude Tag Bundle credential tells you where it can be deleted. When the value is `true`, the Claude Tag API (beta, Claude Enterprise only) can't delete the credential, and the deletion has to happen in claude.ai. Credentials of a type that the API can't add are one example. Any other credential can be deleted through the API by sending its ID.